Lena teaches a software engineering course and wants to show students what habits a guided coding workflow asks of an AI assistant. The prompt of the `/feature-dev` command, part of the Feature Development Plugin in anthropics/claude-plugins-official, lists five core principles for Claude.

First, Claude is to ask clarifying questions. Second, it is to understand before acting, reading and comprehending existing code patterns first. Third, it is to read the files identified by agents: when it launches agents, it asks them for lists of the most important files and reads those files afterward to build detailed context. Fourth, it is to keep things simple and elegant, prioritizing readable, maintainable, architecturally sound code. Fifth, it is to use TodoWrite to track all progress throughout the work.